`has_error=True` is the argument that narrows the Python SDK's `client.beta.deployment_runs.list` to failed runs. Without it, the call returns all runs of a Claude Managed Agents deployment (beta), where a run is the record of one trigger attempt. Failed runs expose `run.error.type` and `run.error.message`.

```python
# All runs for a deployment
for run in client.beta.deployment_runs.list(deployment_id=deployment.id):
    print(run.created_at, run.session_id or run.error.type)

# Failures only
for run in client.beta.deployment_runs.list(deployment_id=deployment.id, has_error=True):
    print(run.created_at, run.error.type, run.error.message)
```